**Q: I'm trying the wait tool in the Claude Messages API. When the model calls `wait`, the API holds on until my slow tool finishes, right?**

No. The API does not wait. The wait tool, `WaitTool20261101`, is what the model calls when it has nothing to do until a running tool call has a result, and the timing after that call belongs to you. Send your next request when a result is ready, or when a time limit has passed. Two limits count: any `timeout_seconds` value in the `wait` call's input, and your own `max_wait_seconds`. So even if the slow tool is still unfinished, the passing of either limit is a reason to send the next request.